Testing a meeting notes app for Mac turns up an inconsistency. An enormous request triggers the app's "too much content" banner, yet a three-hour transcript that is too long for the model produces the generic failure message.

The mapping in Claude for Foundation Models explains it. This beta Swift package, which offers Claude through Apple's Foundation Models framework on the OS 27 betas, surfaces `LanguageModelError.contextSizeExceeded` in two cases: a request over the Claude API's size limit (HTTP 413), and an invalid request whose error message contains the word `context`. The usual error for a prompt that's too long falls outside that mapping. It reaches the app as one of the other API errors, whose type the package doesn't make public.

To cover both, the developer keeps `catch let error as LanguageModelError` for `.contextSizeExceeded` and follows it with a general `catch`, where `localizedDescription` holds the API's error message.